**`/plugin-authoring` in Claude Code**

`/plugin-authoring` loads the reference material that Claude works from when writing a mod. You don't always have to type it, since Claude can load the reference by itself when you ask for a mod. The command is a skill supplied by a built-in plugin, and you can turn that plugin off in `/plugin`. It requires Claude Code v2.1.287 or later.